December 14, 2026 is the date to plan around for the Claude API restrictions on cloud sandboxes with `limited` networking in Claude Managed Agents (beta). Before that day, the API accepts many of the restricted calls. One example is a Messages API call that sandbox code makes with a key from your company's second Claude organization. Move such calls out of the sandbox ahead of the date so that they keep working.